**Predicting whether an image fits a Claude model's token budget**

To tell in advance whether Claude will shrink an image for token reasons, divide its width by 28 and round up, do the same for its height, and multiply the two. A 1075×1520 image gives 39 columns and 55 rows of patches:

```python
import math

tokens = math.ceil(1075 / 28) * math.ceil(1520 / 28)  # 39 * 55 = 2145
```

The product of this Python calculation has to stay within the model's budget on the Claude API (1,568 on the standard tier, 4,784 on the high-resolution tier), or a resize follows. It is the image's visual token cost.